**Q: What do I run before folding a subagent with single-agent-loop-kit?**

A: Run the chain coverage script before changing anything. The fold step of Anthropic's single-agent-loop-kit, which turns a subagent into a skill and tools in the main agent, gives this command:

```bash
python3 <skill folder>/scripts/chain_coverage.py <traces file> .claude/hillclimb/<flow> baseline --exclude <router> --agent <name>
```

Run it for the subagent you are folding, then again for any subagent that shares a tool with it. The script lists chains of work involving the agent you name. Each chain on that list needs a baseline eval task, and the task has to run the whole chain and grade its end. A task that covers only part of a chain does not meet that requirement.